**What does the Wiley connector for Claude return? I'm trying to work out what I'd be working with when I ask a research question.**

The connector is called Scholar Gateway by Wiley, and it is one of the scientific research and discovery connectors in Claude for Life Sciences. It supplies the most relevant snippets of scientific research papers for use within Claude. Two details matter here. What you work with is snippets, meaning the relevant portions of papers, and the access it provides is authenticated.